A missing Transcript in an Enterprise Frontier Safeguards (beta) workspace on Claude Platform on AWS can trace back to a setting that was off when the request was sent. Such requests might lack a Transcript even after the setting is switched on. To prevent the gap, open the Compliance page in the Claude Console before sending requests, confirm that the **Compliance API** toggle is on, and leave it on.